**Exiting 0 when the workload already exists**

A Claude Code `spawn-runner` hook might treat an existing workload as success, exiting 0 and creating nothing. For a session re-opened by a user message after its on-demand runner exited, no runner starts. The session shows **Queued** until 10 consecutive requests have ended this way, and then it shows **Failed**. In the self-hosted environment's **Activity** tab (self-hosting is a Team and Enterprise public beta), its spawn error reads `runner did not register within ETA after max attempts`.